A staff engineer's company has run a central proxy for all language model traffic for two years. It covers what the company needs, and several teams depend on it. Now that developers are adopting Claude Code, his manager asks whether the proxy has to be replaced by Anthropic's own offering.

It doesn't. Claude apps gateway is Anthropic's self-hosted gateway between Claude Code clients and a model provider, but it is not the only option. An organization that already runs an LLM gateway or API gateway that meets its needs can keep using it and configure Claude Code against it.

His task is to check compatibility. Claude Code expects certain things from any gateway: it calls specific endpoints, and certain headers and body fields have to be forwarded, because some functionality stops working when they are stripped. He verifies that the existing proxy passes these through.